A language school runs a bot on a Linux server that should play recorded pronunciation drills into Zoom sessions, and the server has no physical microphone. Its developer, Anya, needs a way to feed her own sound in.

In the Zoom Video SDK on Linux, an app sends custom audio by implementing `IZoomVideoSDKVirtualAudioMic`, a virtual mic. The Zoom plugin's guide, in Anthropic's knowledge-work-plugins repository, shows four callbacks. `onMicInitialize` receives an `IZoomVideoSDKAudioSender*` and stores it. `onMicStartSend` is where the app sends its PCM audio through that sender. `onMicStopSend` is left empty in the example. `onMicUninitialized` sets the stored sender to `nullptr`. With the sending loop left out, the outline is:

```cpp
class VirtualMic : public IZoomVideoSDKVirtualAudioMic {
    IZoomVideoSDKAudioSender* sender_;
    
    void onMicInitialize(IZoomVideoSDKAudioSender* sender) override {
        sender_ = sender;
    }
    
    void onMicStartSend() override {
        // Load PCM audio file
    }
    
    void onMicStopSend() override {}
    void onMicUninitialized() override { sender_ = nullptr; }
};
```

Anya loads and sends her drills inside `onMicStartSend`.